**The reserved `ant__` tool name prefix in Managed Agents**

The `ant__` prefix is reserved for tool names in Claude Managed Agents (beta). If an agent already has a custom tool whose name starts with it, an update fails with a 400 error until you send `tools` without that name. Rename or remove the tool in the same update that turns on dynamic workflows, the background programs that run many agents. Session creation is checked too: a new session is refused with a 400 error if its agent, or an agent in `subagents.predefined_agents` or `workflows.predefined_agents`, has such a tool. Dynamic workflows use `multiagent_20261001`, a type unavailable on Amazon Bedrock.